Settings > Billing is where a Claude Pro, Max, or Ultra subscription is cancelled if it was bought on the web version of Claude (claude.ai) or in Claude Desktop for Mac, Windows, or Linux. Log in to the account in a web browser or open the desktop app. Click your initials or name in the lower left corner, select "Settings" from the menu, go to Settings > Billing (claude.ai/settings/billing), and click the "Cancel" button.